An engineer on a solar-panel quoting tool spends an hour checking request syntax because the Claude API suddenly returns HTTP 400 with error type `invalid_request_error`. The payload hasn't changed.

The message text gives the cause. If it starts with `You have reached your specified API usage limits`, usage has reached a spend limit that the organization set for itself. If it starts with `You have reached your specified workspace API usage limits`, the limit belongs to a workspace. Matching those prefixes lets the tool report a spending stop and not a malformed request.

Claude Code is a special case. Limits on the Claude Code workspace are checked separately, so Claude Code requests over that workspace's limit can instead receive a 429 that carries a `retry-after` header.